**Subagents for cost savings: when yes, when no?**

Yes when a Claude workflow contains one self-contained step that produces bulky intermediate results. Hand that step to a subagent, a separate model run that does the work apart from the main conversation, and optionally put the subagent on a cheaper model. A step that sifts through many files to return a short finding has that shape. No when the deciding model needs the intermediate context to judge well. If the final call depends on seeing the details that the step worked through, keep the step where the deciding model can see them. After making the change, compare pass rate and cost per task against your previous configuration.